Every direction check on a TRES Finance rollup rule comes out backwards if the sign convention is misread, according to a warning in the `tres-rollup-review` skill of the TRES Finance plugin for Claude Code. INFLOW is represented by `+1` and OUTFLOW by `-1`. In the rule JSON as stored or returned, the field that carries this sign is `balance_factor`.